Adding one more language to a support operation could mean another dedicated chatbot or another round of extensive translation work. A business can skip both by building its support chat on Claude, which engages in conversations in over 200 languages. Anthropic's customer support agent guide calls this need scalable multilingual support and attributes the benefit to Claude's multilingual capabilities.